Members of an astronomy club get a weekly JSON list of visible events, which Claude Sonnet 5.6 assembles using web search. Now and then the reply is unusable, and the volunteer developer wonders whether asking a second time is worthwhile.

The unusable replies carry `stop_reason: "schema_enforcement_failed"`, which Claude Sonnet 5.6 and Claude Opus 5.6 return when structured output never matches the JSON schema. After the response is discarded, sending the request again can succeed. Two cautions apply: server tools such as web search can then run again, and a request on a message thread is resent as a new thread.

A second failure calls for inspection. The developer compares the prompt with the schema to check that both ask for the same keys and values. Here the prompt requests a "best viewing hour", while the schema has no such key and requires `rise_time`.